The documentation guidelines of the Computer Use Demo, a quickstart in Anthropic's `anthropics/claude-quickstarts` repository, ask contributors to keep `README.md` up to date and to document new features and changes. All public classes and methods need docstrings. Simple functions get concise, single-line docstrings. For complex functions, the docstring includes a brief description, the args or parameters if not obvious, the return value if not obvious, and any important notes about behavior.